**Exact system prompt wording to trigger a user-messaging tool?**

*Claude Fable 5. Tool `send_to_user` registered, shows text to the user mid-task. Need the sentence.*

You do need one, because Claude Fable 5 rarely calls `send_to_user` when the tool is merely defined. Add elicitation language, meaning an instruction that says when to use the tool, to the system prompt:

```text
Between tool calls, when you have content the user must read verbatim (a partial deliverable, a direct answer to their question), call the send_to_user tool with that content. Use send_to_user only for user-facing content, not for narration or reasoning.
```

The first sentence names the trigger: material that must be read word for word. The second sets the limit, and it is worth keeping, because calling the tool for content not meant for the user defeats its purpose.